Which code is being examined, which distinct workloads (traffic classes) it contains, and which platform it targets are all settled before Claude API costs are profiled. A request that names no files or directories brings in each request builder, agent loop and batch job that calls the Claude API, whereas a request that names some is limited to those. Together these decisions define the scope of the cost audit.